**Are tunnels still managed through the Admin API at `/v1/organizations/tunnels`?**

*Our scripts call the Admin API for tunnels, and as far as I know that's the current way. A teammate says it's been replaced. Did our endpoints get shut off?*

Your teammate is right about the replacement, but the old endpoints haven't been shut off. The Claude API's Tunnels API, under `/v1/tunnels`, supersedes the Admin API endpoints at `/v1/organizations/tunnels`. Those Admin API endpoints remain available during a migration window, so your scripts have time to move over.

When you migrate, account for the status of the newer API. The Tunnels API is in research preview, requires the `anthropic-beta: mcp-tunnels-2026-06-22` header, and may change without a deprecation period.